**Why is Claude Haiku 5.5 treated differently when a stream gets refused?**

*Curious about the reason, and whether our Ruby and PHP services behave alike.*

They don't. Refusals on Claude Haiku 5.5 come with no credit token, which limits what client-side fallback can do in a stream. Client-side fallback is the beta SDK middleware that retries refused Messages API requests on another model. With Claude Haiku 5.5, the Ruby SDK never retries a refusal in a stream, and neither do the TypeScript, C# and Java SDKs. The PHP SDK retries only before any output, as do the Python and Go SDKs. In all seven languages a streamed refusal can still reach your code, so check the stop reason.